The Zoom Contact Center API is rate limited by endpoint category and account plan, according to the rate limiting guide in the Zoom plugin for Claude. Pro accounts are allowed Light 20/sec, Medium 10/sec and Heavy 5/sec with 15,000/day. Business+ accounts, meaning Business, Education, Enterprise and Partners, are allowed Light 40/sec, Medium 20/sec and Heavy 10/sec with 30,000/day. The daily limit listed for Heavy is shared with Resource-Intensive APIs.